Someone wondering how the Node.js permission model changed between v20 and v22 can have Claude Code investigate across many sources. The question goes directly after the name of the built-in workflow, `/deep-research`:

```text
/deep-research What changed in the Node.js permission model between v20 and v22?
```

An approval prompt follows, which varies with the permission mode, and choosing **Yes** lets the workflow proceed. WebSearch has to be available. So do dynamic workflows, offered on paid plans (Pro enables them in `/config`), the Anthropic API, Amazon Bedrock, Google Cloud's Agent Platform and Microsoft Foundry.